**Managed settings file or MDM policy: the home for a copied plugin hook**

The remote machine's managed settings file, or its Claude Code mobile device management (MDM) policy, is where a plugin hook goes so that it blocks actions in Claude Desktop SSH sessions. Confirm first that Claude Code applies the source you chose, because by default it selects one managed source by rank. Everyone the hook applies to must be able to read the file. Server-managed settings are the wrong place, as they also apply on computers that lack the hook's scripts.